**A conversation about an agent that must deliver one pull request**

Two engineers were planning a Claude Managed Agents session in Python.

**Mira:** The agent fixes a bug and hands back a PR. I planned to send the request as a `user.message`.

**Tomas:** A PR is one deliverable that can be checked, and for that the default kickoff is `user.define_outcome`. You supply a description and a rubric, the harness grades each iteration, and the agent revises until it passes.

**Mira:** Could I send a message as well, for context?

**Tomas:** No. Pick one event for the kickoff, never both.

**Mira:** How formal is the rubric?

**Tomas:** A text rubric can be a Markdown list of checkable criteria. One for a pricing report might require a single `report.md` in /mnt/session/outputs/, a source URL for every claim, a summary table with a row per competitor, prices current at the run date with their origin noted, and no TODOs, placeholders or empty sections. Write the equivalent for a PR.

**Mira:** And the number of rounds?

**Tomas:** That is `max_iterations`. It is optional, it defaults to 3, and 20 is the ceiling.

**Mira:** The agent still has to see the code.

**Tomas:** Mount the repository when you call `client.beta.sessions.create`. This entry goes in the `resources` list:

```python
{
    "type": "github_repository",
    "url": "https://github.com/owner/repo",
    "mount_path": "/workspace/repo",
    "authorization_token": os.environ["GITHUB_TOKEN"],
    "checkout": {"type": "branch", "name": "main"},
}
```

**Mira:** So `mount_path` says where the files appear, `checkout` picks the branch, and the token is read from an environment variable after `import os`.